A film crew's call-sheet app quits early after reconnecting. Its developer wrote "if the Claude agent last reported being idle, we're done", and now schedules stay half built while the agent waits for a producer's go-ahead.

An idle status event in Claude Managed Agents doesn't always mean that the work has ended. Provided that the session is not `terminated`, a reconnecting client keeps going when either of these holds:

- The newest status event is an idle with stop reason `requires_action`. In the C# SDK (under `client.Beta`), `idle.StopReason.Value` is then a `BetaManagedAgentsSessionRequiresAction`.
- A `user.message` or `user.define_outcome` event follows the idle in the history.

The app then answers the tool calls that the whole history shows still waiting, never starting one twice, and reads the newly opened stream while skipping event IDs that it has already handled. It stops only for a `terminated` session or another kind of idle with neither user event after it.